Is any pod still reading the previous connect token Secret? On a Claude Enterprise MCP tunnel installed with Helm, ask the cluster, substituting your install name for `mcp-tunnel` if it differs:

```bash
kubectl -n mcp-tunnel get pods -l app.kubernetes.io/instance=mcp-tunnel,app.kubernetes.io/component=gateway \
  -o jsonpath='{..env[?(@.name=="TUNNEL_TOKEN")].valueFrom.secretKeyRef.name}'
```

Output that mixes names, or lacks the new one, means that you shouldn't go further with the switch. The names come from the `secretKeyRef` of each gateway pod's environment variable for the token, `TUNNEL_TOKEN`.